Where does the model choice go in Claude Managed Agents? It goes on the agent, next to the system prompt and the tool list, in the fields `model`, `system` and `tools`. That one versioned definition can then serve many sessions. A small definition in TypeScript needs a `name`, a `model` such as `"claude-opus-5-6"`, and `tools`. The result exposes an ID and a version, read as `agent.id` and `agent.version`, and the SDK method that produces it is `client.beta.agents.create`.